**Q: Our bootstrap server returns `autoModeRules` for Claude Desktop on 3P, but the rules aren't taking effect on some laptops. Why not?**

The likely cause is consent. In Claude Desktop on 3P (third-party mode), `autoModeRules`, the key that adds your organization's rules to Auto mode, is a consent-required key. A value that a bootstrap server delivers applies only after the user approves it. The exception is when machine-scoped device management set that server's address, in which case no approval is needed. The `trustBootstrapDelivery` key overrides that default.

Approval concerns bootstrap delivery only. If you set `autoModeRules` in an MDM profile, in the local configuration file or in the Enterprise Admin Console, the value applies without the user approving it.